**Welcome note to an engineer inheriting a Google Cloud workload that calls Claude**

You are taking over a service that reaches the Claude API through Workload Identity Federation (WIF), so here is the background.

Our workload has a Google service account attached. Google signs an identity token for that account, with `https://accounts.google.com` as the issuer, and the workload trades that token for a short-lived Claude API access token. Anthropic checks Google's token directly through standard OpenID Connect (OIDC) discovery. The trade depends on two earlier steps: the Google issuer was registered with Anthropic, and our Google service account was bound to an Anthropic service account.

You will find very little configuration in the Google project, and that is expected. Google automatically issues identity tokens to any workload with an attached service account, so attaching the right account is the whole Google-side job. On Cloud Run, Cloud Functions, App Engine and Compute Engine (GCE), a dedicated account is attached directly. Google Kubernetes Engine (GKE) gets there through Workload Identity and an annotation.

When you federate another service, confirm three things first:

1. It runs in a Google Cloud project on Cloud Run, Cloud Functions, App Engine, Compute Engine or GKE.
2. Its attached account is a user-managed Google service account. The Compute Engine default service account does not meet this prerequisite.
3. You have permission in the Claude Console to create service accounts, federation issuers and federation rules for our Anthropic organization.

One exception will come up. A team that uses Claude Models on Google Cloud (Anthropic managed) skips this federation setup and authenticates with Google Cloud credentials.